**My coworkers want the custom skill I made. Do I have to wrap it in a plugin before I can give it to them?**

Not on Team and Enterprise plans, where you can share or publish a single skill on its own. Open it from your skills list at claude.ai/customize/skills/yours and use **Share** or **Publish to org**. A plugin has these same two controls, and they behave the same way here: **Share** matches sharing a plugin with specific people, and **Publish to org** matches publishing one to your organization.

Before you hand it over, read through the instructions and any scripts. Recipients should be able to see what the skill does, so keep both plain enough for someone else to review.